**Drifting clocks and reused tokens**

Jun is an SRE for a fleet-management connector. To quiet expiry errors, a teammate allowed five minutes of clock tolerance, and nothing stops the same sign-in token from being submitted twice.

Both settings break the validation rules of Enterprise Managed Auth, the Claude Team and Enterprise feature in which Claude presents a signed JWT, the identity assertion, to the connector's authorization server.

For the Time check, `exp` must not have passed and `iat` must not be in the future, with at most 60 seconds of clock skew. For the Replay check, each `jti` from an issuer is accepted once and remembered until `exp` plus the skew. With `exp` at 1790000045 and 60 seconds of skew, Jun stores the `jti` until 1790000105. If `jti` is missing, or it can't be checked, the request is rejected. These failures return `invalid_grant`.